**A lead agent with three specialists, and nobody mentioned workflows**

Suppose a project calls for a Claude Managed Agents (beta) lead that delegates to a reviewer, a test writer and a researcher. Nobody has ruled out background runs, and nobody has asked for a cheap agent. The advice in that situation is to let the lead start runs of many agents when a task warrants it, because an agent that uses other agents should have this ability unless it was declined or cost must stay low. The setting is dynamic workflows, `workflows: {"type": "enabled"}` on the `multiagent_20261001` type.